# Compatibility Reference: Which Messages Features Work in a Message Batch

The Message Batches API runs Claude Messages requests asynchronously in bulk, and almost anything valid in the Messages API can go into a batch. Use these tables to look up one feature.

## Accepted

| Feature | Notes |
| --- | --- |
| Vision | Supported |
| System messages | Supported |
| Multi-turn conversations | Supported |
| Extended thinking | Supported |
| Tool use | Supported |
| Server tools | All of them: web search, web fetch, code execution, MCP connectors, advisor, tool search |
| Resumable Messages | Beta; continues a long response in a later request |
| Other beta features | Most are supported, but not all |

These features do not have to be sorted into separate batches. Every request is processed independently, so an image request, a ten-turn conversation and a request using extended thinking can share one batch.

## Rejected with a validation error

| Setting | Feature it belongs to |
| --- | --- |
| `stream: true` | Streaming |
| `speed` | Fast mode |
| `fallbacks` | Server-side fallback |
| `status` on a `tool_result` block | Async tools |
| `wait_20261101` tool | Async tools |
| `server_timeout_minutes` | Server timeout (beta) |
| `max_tokens: 0` | Cache pre-warming |

Two pairs of rows are easy to confuse. Tool use in general is allowed, yet async tools are unavailable in batch requests, so a request that carries `wait_20261101` or puts `status` on a `tool_result` block fails validation. Likewise, beta status alone does not tell you the answer: Resumable Messages is accepted, while `server_timeout_minutes` is refused because batch requests always run under the default server timeout.